The fail rule tells the model × effort cost walk, an eval-driven search across Claude model tiers (rows) and effort levels (columns), what to do when a cell misses the quality floor. On a fail at tier k and effort e, every lower tier is presumed to fail at effort e too, which is the tier-monotonicity assumption, and the walk steps right to higher effort. After an incumbent (the current best passing cell, costing c*) exists, rightward steps enter only cells projected under c* and are capped at one or two notches, since quality is too weakly monotone in effort to chase further.